**Q: We reach Claude through cloud providers. Does the SDK's refusal retry feature only work on Anthropic's own API?**

It isn't limited to the Claude API. Client-side fallback, the SDK middleware that resends a refused Messages API request to the next model you list, is offered on seven platforms, in beta on every one:

- Claude API
- Amazon Bedrock
- Amazon Bedrock (bedrock-runtime)
- Claude Platform on AWS
- Claude Models on Google Cloud (Anthropic managed)
- Claude Models on Google Cloud (Google managed)
- Microsoft Foundry

One of the main reasons to use it is that the API can't do the retry for your model or platform. Where server-side fallback is available to you, prefer it, as it needs one request instead of two.